For a debugging timeline in a meal-kit company's supplier-review tool, a developer wants a row reading "results handed back to the agent." He searches the stream of his Claude Managed Agents (beta) session for that hand-off and finds nothing after `workflow_run.status_ended` except the agent working again.

Nothing was dropped. With dynamic workflows, the agent starts workflow runs for work with many pieces, and when a run ends the server tells the agent through an ending notice. The notice is not an event on any stream, so waiting for an `agent.thread_message_received` from the run is pointless.

What does reach the client are the events of the turn the agent takes on the notice. His timeline can place the row between `workflow_run.status_ended` and those events. A run ended by the session being archived or terminated gets neither notice nor turn.